**What a thinking block's `signature` records**

The `signature` of a `thinking` block on the Claude API records three things: the model that produced the block, the conversation record, and the previous thinking block. The producing model sits beside the conversation record as its own item. When a client sends the block back in a later request, the API uses the recorded model for the model check (does the current model read that model's blocks?) and the conversation record for the prefix check (is the earlier conversation unchanged?).